**Multiple entries under `upstreams`**

The `upstreams` list in the Claude apps gateway's `gateway.yaml` says where inference goes, and it can hold more than one entry. The gateway tries entries in order and moves to the next on a response that fails over. Upstreams that share a provider each need a distinct `name:`.

```yaml
upstreams:
  - name: bedrock-pt
    provider: bedrock
    region: us-east-1
    auth: {}
  - name: bedrock-od
    provider: bedrock
    region: us-west-2
    auth: {}
```

A failover between cloud providers, or to the direct Anthropic API, changes which agreement, geography, and other terms govern the request.